`working` and `input_required` are the two in-progress task statuses after `submitted` in Model Context Protocol (MCP) proposal SEP-1686 (Tasks, created 2025-10-20), where a task tracks the execution of a request. Receivers, the parties handling such requests, MUST use only valid transitions. A `working` task may move to `input_required` or to a terminal status (`completed`, `failed`, `cancelled` or `unknown`). An `input_required` task may move to `working` or to a terminal status. Neither may return to `submitted`. SEP-1686 is a historical record of the experimental feature in the `2025-11-25` specification.